**Decision Guide: Choosing the Output Format in tax-season-organizer**

The tax-season-organizer skill in Anthropic's small-business plugin produces a quarterly tax estimate or a 1099 package for a US owner's accountant. To pick a delivery format, the skill directs Claude to the stored `Output preference` in the `## Business context` block. The governing rule is the shared style guide file `../../shared/artifact-style.md`. A markdown file is never the default, so Claude should produce one only when the preference asks for it.

| Stored preference | What the skill tells Claude to deliver | Conditions |
|---|---|---|
| Visual artifact (the default) | An HTML summary page in the house style | Opens with the not-tax-advice line |
| docx | A DOCX file | Same content as the visual artifact |
| md | A markdown file | Same content as the visual artifact |
| notion | A Notion page created via the connector | Named destination, never overwriting |
| canva | A Canva Doc created via the Canva connector | A new design each run, named with the date; tables become lists |
| Best for skill | The visual artifact | Chosen because the output is a status page over accountant-bound documents |

Two rows depend on a live connection. When the preference is notion or canva and that tool is not connected, the skill falls back to the visual artifact. It also requires Claude to tell the owner that the missing connection is the reason for the change.

The Notion and Canva rules handle existing work in different terms. A Notion page goes to a named destination and must not overwrite anything. A Canva Doc is created as a fresh design on every run, with the date in its name.